**Finding out why a Claude Code plugin or marketplace checkout failed**

To learn why a plugin or marketplace install or update stopped partway through its checkout, reproduce the failure while Claude Code is logging to a file. Launch Claude Code with `claude --debug-file <path>`, where `<path>` is the location for the debug log. Run the same install or update again from `/plugin`, then open the log file and look for the cause. This is the recovery procedure for the message `Couldn't finish the checkout. Run with --debug.`